A co-teacher circulating during a writing block notices several students making similar mistakes. He is unsure what to say to them, or at what point to gather them at the back table.

Per-level misconception notes cover exactly this, and rule R5 of the ELA reference in Anthropic's `k12-lesson-differentiation` skill makes them one of four required elements of every differentiated lesson. Also called common error notes, they live in the teacher plan and contain three parts:

- common errors specific to each tier (below, at and above),
- a teacher prompt,
- a signal for pulling a small group.

What counts as an error depends on the strand. For reading, the notes cover comprehension errors. For writing, they cover craft or structure errors. In this writing block, the co-teacher would look up the students' tier in the plan, find the craft or structure errors listed, use the prompt, and watch for the stated signal.